Code Review in Claude Code can check pull requests automatically, in the repositories that a team chooses. Anthropic presents it alongside two related tools. The security guidance plugin, which is optional, reviews the code Claude writes as it goes. Claude Security, which is in beta, finds issues in the code a team already has and suggests fixes for them.